An accountant's Windows laptop keeps failing at the work-account step when she signs in to Claude Desktop on 3P. Marcus, the firm's systems administrator, has Event Viewer open and has been scrolling through unrelated entries looking for anything about the attempt.

The firm configured Claude Desktop on 3P to run its Microsoft Entra ID sign-in through the OS identity broker, the operating system's built-in Microsoft sign-in component. On Windows, that component is Web Account Manager (WAM). WAM keeps its diagnostics outside the Claude Desktop app, in one specific place in Event Viewer.

Marcus expands the tree in this order: **Applications and Services Logs → Microsoft → Windows → AAD → Operational**. The WAM events appear there. This path applies to Windows only; on macOS, the broker's diagnostics go to the unified log through Intune Company Portal.